**Reading a sample `usage.iterations` array**

`usage.iterations` looks like this when `claude-fable-5` declines and server-side fallback (a Claude API beta) retries on another model, shown as `FALLBACK_MODEL_ID`:

```json
{
  "usage": {
    "input_tokens": 412,
    "output_tokens": 264,
    "iterations": [
      {
        "type": "message",
        "model": "claude-fable-5",
        "input_tokens": 535,
        "output_tokens": 0,
        "cache_read_input_tokens": 0,
        "cache_creation_input_tokens": 0
      },
      {
        "type": "fallback_message",
        "model": "FALLBACK_MODEL_ID",
        "input_tokens": 412,
        "output_tokens": 264,
        "cache_read_input_tokens": 0,
        "cache_creation_input_tokens": 0
      }
    ]
  }
}
```

The declined attempt is listed first as `message`, and the answering one follows as `fallback_message`. The top-level figures repeat only the second entry's 412 and 264.